"The new kiln-cooling command is live on our server, so why does the assistant act as if it doesn't exist?" asks a developer at a ceramics factory. The factory's MCP (Model Context Protocol) server is reachable only on its own network. A Claude Managed Agents (beta) self-hosted sandbox worker, started days earlier, serves its tools as custom tools.

Wrapped tools are declared, not discovered at runtime. The worker asks the server for its tool list a single time, at startup. In the Python SDK pattern, that happens before the worker begins running:

```python
listed = await mcp_session.list_tools()
mcp_tools = [async_mcp_tool(tool, mcp_session) for tool in listed.tools]
```

Anything the server gains afterward is missing from that list, and the worker cannot add tools to a running session. To make the command available, the developer declares the tools again, on the agent or on an idle session, and then restarts the worker.